Version suffixes differ between Claude model families, which matters when typing an ID by hand. Opus and Sonnet go 5, 5-5, 5-6: `claude-opus-5`, `claude-opus-5-5`, `claude-opus-5-6`, `claude-sonnet-5`, `claude-sonnet-5-5` and `claude-sonnet-5-6`. Fable and Mythos go 5, 5-1, 5-2: `claude-fable-5`, `claude-fable-5-1`, `claude-fable-5-2`, `claude-mythos-5`, `claude-mythos-5-1` and `claude-mythos-5-2`. Two IDs stand apart, `claude-haiku-5-5` and `claude-mythos-preview`. Alongside the Claude 4-series models, all of these are supported by the Messages API.